Dana leads a site reliability team and wants Claude to take part in the team's shared channel, carrying over what was discussed earlier so that nobody has to paste the background in again. In her organization, the feature she had in mind won't run.

That feature is Claude Tag, and Dana's company has Zero Data Retention (ZDR) enabled for Claude Code on Claude for Enterprise. ZDR means Anthropic processes Claude Code prompts and responses in real time and does not store them afterward, apart from legal and misuse exceptions. Claude Tag retains channel memory and session transcripts, so it falls among the features that ZDR disables automatically. The block is applied in the backend regardless of what the client displays, so Claude Tag stays unavailable for Dana's organization while ZDR is on.